**Account research in Claude Cowork: the task and the Sales plugin**

Account research is a sales use case for Claude Cowork. Its output is a one-page brief that answers two questions about a target company: what has changed there, and where the seller fits. The material comes from three places, namely the history held in the seller's CRM (customer relationship management system), public signals about the company, and the seller's own notes.

The Sales plugin gives this work a prepared starting point. It covers a wide part of a seller's job: prospecting, crafting outreach, building deal strategy, preparing for calls, managing the pipeline and writing personalized messaging. The plugin ships with prospecting skills, whose names begin with a slash. Two of them are these:

- `/account-research` researches a company or a person and returns actionable sales intel. It is already structured to gather CRM history, public signals and notes into a single page, which matches the shape of an account brief.
- `/call-prep` gets a seller ready for a sales call. It supplies account context, research on the attendees and a suggested agenda.

The two skills differ in subject. One is about a company or an individual, and the other is about a specific call.

Installing the plugin is not a requirement for producing a brief. In an organization where an admin manages plugins, the Sales plugin may not be available yet. A seller in that position skips the plugin step and writes a plain prompt to Claude in Cowork that describes the brief, and that prompt works without the plugin.